Minutes after IT announced a new forecasting skill, an analyst started a chat in Excel and sent her question at once. Claude answered without the skill, and she suspects the rollout failed.

Her firm deploys Claude for M365 on a third-party platform, where a bootstrap endpoint supplies admin-provisioned skills. Starting a chat can trigger a refresh, but the load runs in the background and the chat never waits for it. A message sent before the load ends goes without the new skill, and a message sent afterwards has it. All skills in a load become available together, when its last download ends.

She can select + and then Skills and watch the list, because a list that is open when the load ends shows the new skill. If the refresh call fails or takes more than 10 seconds, the add-in keeps the skills it already has.